**I imported `Anthropic\Beta\Agents\BetaManagedAgentsAgentParams` to start a session with my MCP vault. That's the right namespace, isn't it?**

Not for this class. In the Claude PHP SDK, `BetaManagedAgentsAgentParams` is in `Anthropic\Beta\Sessions`, not `Anthropic\Beta\Agents`. With the import fixed, a Managed Agents session gets its MCP credentials through `vaultIDs`, an array with the IDs of the vaults that hold credentials for the agent's MCP server URLs.

```php
use Anthropic\Beta\Sessions\BetaManagedAgentsAgentParams;

$session = $client->beta->sessions->create(
    agent: BetaManagedAgentsAgentParams::with(
        id: $agent->id,
        version: $agent->version,
    ),
    environmentID: $environment->id,
    asyncTools: ['type' => 'enabled'],
    vaultIDs: [$vault->id],
);
```

The agent must already exist, created with `$client->beta->agents->create()`. This example needs PHP SDK 1.0.0 or later, as earlier versions require a `type:` argument on most `::with()` calls.